"Web Component View: UI Customization and Limitations" is a reference file in the Zoom plugin, a partner-built Claude plugin kept in the GitHub repository anthropics/knowledge-work-plugins. It sits among the plugin's meeting-sdk web references and takes up common questions about the Zoom Meeting SDK interface: "How do I hide meeting info / passcode / invite URL?", "How do I remove Participants / Audio / Video / Share buttons?" and "Can I fully customize the Meeting SDK UI?"